**Q: My Managed Agents webhook gets session-idle events just fine, but my branch for vault credential refresh failures never fires. I thought one endpoint received everything?**

An endpoint receives only the event types that it is subscribed to. Managed Agents webhook subscriptions are made per `data.type`, the field in each payload that names the kind of event. If your endpoint is subscribed to `session.status_idled` alone, Anthropic never sends it `vault_credential.refresh_failed`, whatever branches your handler contains.

Check the endpoint's event types in the Console under **Manage -> Webhooks**, and make sure that every `data.type` value your code handles is among its subscriptions. The same rule keeps traffic down: leave a type unsubscribed and its events won't reach that endpoint.